# Configuration snippet: a model allowlist for fine-grained tool streaming

An application that routes traffic among several Claude models can check, before building a request, whether the chosen model supports fine-grained tool streaming. This Claude API feature shortens the wait for the first fragment of a large tool parameter, such as a document or a code block, by passing input to the client while Claude is generating it. It is meant for latency-sensitive applications. Its cost is that the API neither buffers nor validates the input, so the result may not be valid JSON.

Twenty models support it. Here they are as a Python set, grouped by family:

```python
SUPPORTED = {
    # Opus
    "claude-opus-5-6", "claude-opus-5-5", "claude-opus-5",
    "claude-opus-4-8", "claude-opus-4-7", "claude-opus-4-6",
    "claude-opus-4-5-20251101",
    # Sonnet
    "claude-sonnet-5-6", "claude-sonnet-5-5", "claude-sonnet-5",
    "claude-sonnet-4-6",
    # Haiku
    "claude-haiku-5-5", "claude-haiku-4-5-20251001",
    # Fable
    "claude-fable-5-2", "claude-fable-5-1", "claude-fable-5",
    # Mythos
    "claude-mythos-5-2", "claude-mythos-5-1", "claude-mythos-5",
    "claude-mythos-preview",
}

def make_tool(tool, model):
    if model in SUPPORTED:
        return {**tool, "eager_input_streaming": True}
    return tool
```

The helper adds the `eager_input_streaming` field to a user-defined tool definition, and the request must also have streaming enabled.

Six of the entries belong to the 4-series: four Opus models, one Sonnet model and one Haiku model. Two of those identifiers carry a date suffix, `claude-opus-4-5-20251101` and `claude-haiku-4-5-20251001`. The other fourteen are three each of Opus, Sonnet and Fable, four Mythos models including `claude-mythos-preview`, and `claude-haiku-5-5`.

Membership in this set describes feature support only. On data handling, requests that use fine-grained tool streaming are eligible for zero data retention (ZDR), and restrictions apply to Covered Models.